**Do I literally write `upstream.tls.ca_file:` with the dots in my Helm `values.yaml` for the MCP tunnel?**

No. Each dot marks a nested key. On a Helm deployment of the Claude Enterprise MCP tunnel stack, the `mcp-proxy` fields are indented under `gateway.config`. With an example path and range, that looks like this:

```yaml
gateway:
  config:
    upstream:
      tls:
        ca_file: /certs/ca-bundle.crt
      allowed_ips:
        - 10.0.0.0/8
```

Both `tls` and `allowed_ips` sit inside one `upstream` key. When you add `allowed_ips` lines, merge them into the existing block and don't create a second `upstream`.

The path only names the CA bundle. To get the file into the proxy's container, mount it with `gateway.extraVolumes` and `gateway.extraVolumeMounts`.